JSON conversion works fully in one direction only for the structs that carry requests in the Anthropic Go SDK. Going from struct to JSON is correct. Going from JSON to struct and back to JSON is not fully supported, and whatever gets dropped along the way is dropped without an error to check. The design assumes that these values are built in code and sent to the Claude API. You can tell which types behave this way by looking for `Param` in the name, as in `ToolUnionParam` and `MessageNewParams`.